**`budget_reached`: how a session leaves this state**

`budget_reached` is the `stop_reason` of a Claude Managed Agents (beta) session that went idle because its list cost, meaning its consumption priced at public list rates, hit the cap. A session update continues it, in one of two forms. The update can set a new `max_list_cost`, or it can remove the budget, which is irreversible for that session. As soon as the update is accepted, the work that the budget paused picks up automatically, and the client has nothing further to send for that work.